**Q: I'm writing a response schema for my client. Can I mark `resumption` inside `stop_details` as required once the feature is on?**

Make it optional. With Resumable Messages (beta header `resumption-2026-10-08`), a stop such as `end_turn` or `tool_use` has no `resumption` field in `stop_details` at all. A schema that requires the field would fail on a turn that finishes normally.

In the Python SDK, read the field only for the stop types that can pause a turn, then confirm that a token is on offer. Here `response` is the final message of a stream:

```python
resumption = None
if details := response.stop_details:
    match details.type:
        case "max_tokens" | "server_timeout" | "pause_turn":
            resumption = details.resumption

can_resume = bool(resumption and resumption.type == "available")
```

When `can_resume` is false, stop resuming and look at `stop_reason`.